# Code review: creating an inline-key federation issuer

This curl script calls the Claude API's beta Create Federation Issuer endpoint to register an OIDC issuer for workload identity federation.

```bash
curl https://api.anthropic.com/v1/organizations/federation_issuers \
    -H 'Content-Type: application/json' \
    -H "Authorization: Bearer $ADMIN_API_KEY" \
    -d '{
          "issuer_url": "https://ci.example.com",
          "name": "Build_Cluster",
          "jwks": {"type": "inline", "keys": []},
          "max_jwt_lifetime_seconds": 259200
        }'
```

**Credential.** The endpoint does not take Admin API keys. Use an OAuth access token carrying the `org:admin` scope, from `ant auth login --scope org:admin` or from a workload identity federation rule.

**Name.** `Build_Cluster` is not a valid slug. A name uses lowercase letters, digits and hyphens, with a length of 1 to 255 characters. Names are also unique per organization, so running the script again after a successful creation returns HTTP 409.

**Keys.** Inline mode supplies the signing keys directly, with no network fetch, but `keys` must contain at least one JWK object. An empty array falls short of that minimum.

**Lifetime.** `max_jwt_lifetime_seconds` caps the spread between an assertion's `iat` and `exp` claims. The allowed range is 1 to 176400 seconds (49 hours), so 259200 is too large. Omitting it gives 3600, or one hour. Confirm too that the issuer's tokens carry both claims, because an assertion with no `iat` is rejected.

In the revision, `OAUTH_TOKEN` holds the `org:admin` token and `JWK` holds one JWK object as JSON.

```bash
curl https://api.anthropic.com/v1/organizations/federation_issuers \
    -H 'Content-Type: application/json' \
    -H "Authorization: Bearer $OAUTH_TOKEN" \
    -d '{
          "issuer_url": "https://ci.example.com",
          "name": "build-cluster",
          "jwks": {"type": "inline", "keys": ['"$JWK"']},
          "max_jwt_lifetime_seconds": 176400
        }'
```